Building a complete list of Claude API models in C# requires reading past the first page of results. With the Anthropic C# SDK, a program awaits `client.Models.List()` to get a `ModelListPage`, but that page's `Items` property is limited to one page. To visit the entries of every page, the program runs `await foreach` over the sequence returned by the page's `Paginate()` method.

```csharp
using System;
using Anthropic;

AnthropicClient client = new();

var page = await client.Models.List();
await foreach (var m in page.Paginate())
{
    Console.WriteLine(m);
}
```